Telling a reader to see `tools.md`, with nothing but the file name, is not how a docstring in the Anthropic SDK for Python refers users onward. Two targets are acceptable instead: a page of the docs, or the GitHub URL of the file in question. This requirement to link appears with the other comment and docstring conventions in the `CLAUDE.md` guide of the anthropics/anthropic-sdk-python repository.